Turning on async tools in Claude Managed Agents (beta, header `managed-agents-2026-04-01`) happens when the session is created. The custom tool's definition on the agent stays as usual, with its type, name, description and input schema. This `deploy` definition, written for the Python SDK, is suitable for background use exactly as it stands:

```python
{
    "type": "custom",
    "name": "deploy",
    "description": "Deploy a Git branch to staging",
    "input_schema": {
        "type": "object",
        "properties": {
            "branch": {"type": "string", "description": "Branch name"},
        },
        "required": ["branch"],
    },
}
```

Nothing is added to it to let the client run the tool in the background and message the agent meanwhile.